`configuration` is a field of each entry in the `runs[]` array of `benchmark.json`, the file produced by Benchmark mode in the skill-creator skill of Anthropic's claude-plugins-official repository. Only two values are allowed: `"with_skill"` and `"without_skill"`. The value must match one of them exactly, because the skill-creator viewer relies on this exact string for grouping and color coding.

```json
"configuration": "with_skill",
```